**Is file analysis with Claude's code execution tool limited to tabular data?**

It goes beyond tables. The Python environment in the code execution sandbox can process several kinds of files uploaded through the Files API, including:

- CSV files
- Excel workbooks, both .xlsx and .xls
- JSON
- XML
- Images in JPEG, PNG, GIF or WebP format
- Text files such as .txt, .md and .py, among others

A JSON export, a Markdown changelog or an animated GIF can therefore be handed over just like a spreadsheet. The procedure on the Claude API is the same for each type: upload the file, reference its ID in a `container_upload` content block of the user message, and include the code execution tool in the request.